# Worked example: an agent with 60 strict tools on the Claude API

A team gives `claude-opus-5-6` 60 tools, each with `strict: true`. Strict tool use shares its JSON Schema limitations with JSON outputs, the other part of structured outputs. The team checks three things.

**Is the tool count allowed?** Yes. The one explicit complexity limit is 256 strict tools per request, and 60 is well under it. Claude 5.5 and earlier models have some different rules and limits, so moving to one of them would need a fresh check.

**Does that settle complexity?** No. The API compiles the schemas and caps the compiled size internally to prevent excessive compilation times. These tools have nested objects, union types, and many optional parameters, and such features interact with the tool count to make the compiled form disproportionately big. Sixty tools could exceed the internal limits, in which case the team must simplify its schemas.

**Are the handlers reading inputs safely?** One handler takes the first value as the city:

```json
{
  "type": "object",
  "properties": {
    "city": { "type": "string" },
    "date": { "type": ["string", "null"] }
  },
  "required": ["city", "date"],
  "additionalProperties": false
}
```

Strict tool inputs may list properties in any order, so the handler has to fetch `city` by name. Schema order is preserved for required properties in JSON outputs, while optional ones can appear at any position with most schemas.

The `date` field shows the recommended way to avoid losing values on any model: it is required, and `null` covers a missing date. On Claude 5.5 and earlier models, such a property counts toward the union type limit.